Before shipping a podcast-transcript search tool, a Rust developer wants to review every optional piece of the `anthropic` crate. She has copied a short list into her team wiki and is about to label it complete.

That label would be wrong. Her list holds these Cargo features, the named options of the Anthropic Rust SDK: `admin`, `schemars`, the cloud platform clients (`bedrock`, `aws`, `vertex`, `google-cloud`, `foundry`), `opentelemetry-0_33`, `test-util` and `native-tls`. The SDK has additional features beyond those, and the crate's reference at https://docs.rs/anthropic lists the remaining ones. She should check there before deciding that an option is missing, and link to that reference from the wiki.

Whichever feature she finds, she enables it in the usual way:

```bash
cargo add anthropic --features <feature>
```

The SDK is in beta, with breaking changes possible in minor releases before version 1.0.